A hardware engineer is designing a smart thermostat and plans to put some GPL-licensed code on the device itself, figuring the licensing paperwork can wait until launch. The `oss-review` skill, found in the ip-legal plugin of Anthropic's claude-for-legal repository, warns against that timing.

It treats this case as the embedded or firmware deployment model, meaning software shipped in hardware or as closed-system firmware. The skill notes that GPL is especially hard to comply with there, because compliance can involve source disclosure, a reproducible build and, in some cases, installation information. Its advice is direct: "Plan for this before shipping, not after." For the thermostat team, that means identifying the GPL components while the firmware is still being designed. Since GPL is strong copyleft, the skill also routes it to an attorney before the dependency ships.